Adaptive thinking is the standard way to get reasoning from Claude, and effort is the control that goes with it for depth and cost. It stays the right choice even when a model also accepts extended thinking, the deprecated Messages API mode with a fixed `budget_tokens` value. Two exceptions keep extended thinking in use: thinking is needed from a model that rejects adaptive thinking, or existing code still sets a thinking budget and has not yet been migrated.